Over several years, a manufacturer's security administrator built custom patterns in Trellix that spot internal part numbers on laptops, servers, and collaboration software. Now that engineers use Claude Enterprise, he dreads rebuilding those rules for one more application.

He can reuse them through the Trellix integration with the Claude Compliance API, which gives security platforms access to Claude Enterprise conversation content. The integration checks all chat content, artifacts, and responses against customer-defined privacy policies using Trellix's Data Security Engine, and it creates detection and audit events in Trellix Helix. The customer-specific patterns and policies defined for endpoint, server, and collaboration software apply to Claude as well.

He asks the Primary Owner, the only role able to do so, to enable the Compliance API in Organization settings > API. After an access key is created, the Trellix setup guide walks through the connection.